One response from Claude can mix prose with requests to run tools, and a Ruby client has to separate the two. With the Anthropic Ruby SDK, the class of each block in `response.content` tells them apart. The Model Context Protocol (MCP) client tutorial for Ruby gathers `block.text` from the prose blocks and keeps the tool requests, each with an `id`, `name` and `input`, for execution. A response holding no tool requests ends the work with `return final_text.join("\n") if tool_uses.empty?`. The prose class is `Anthropic::Models::TextBlock`, and the request class is `Anthropic::Models::ToolUseBlock`.